`The block is bound to a different conversation` is the 400 error message to expect if a deployment replaces the advisor in the beta advisor tool while Claude Fable 5.2 or Claude Mythos 5.2 conversations are still in progress and their thinking blocks are sent back. The new advisor `model` alters `tools`, so the prefix check fails. Limiting the switch to new conversations avoids the error. To continue existing ones by dropping the affected blocks, which can raise output tokens, add the beta header `thinking-binding-controls-2026-08-01` and set `thinking.block_binding.prefix_mismatch_behavior` to `"drop_block"`.